The `from_bytes` constructor on `anthropic::Upload` covers in-memory uploads to the Claude Files API from the Anthropic Rust SDK. Its two arguments are the bytes and a filename:

```rust
Upload::from_bytes(bytes, "report.pdf")
```

The media type is then set with `content_type()`, the same call that follows `Upload::from_path` for files on disk; for a PDF it is `.content_type("application/pdf")`. The resulting `Upload` is what `client.files().upload(upload).await?` sends.